Who holds the bucket and key when a company reaches Claude through a vendor's product with EFS? The company does, with setup help from the vendor. Reviewing every Safety Case likewise falls to the company's own team. Planning shouldn't count on Enterprise Data Controls for this traffic, since requests routed through a vendor lie outside its coverage. This is how responsibilities divide for Enterprise Frontier Safeguards (EFS), a beta program from Anthropic, on the vendor route.